**Where's the "Run as task" toggle in the MCP Inspector? Connected on 2026-07-28 and it's gone.**

It doesn't exist on a modern-era (2026-07-28) connection; **Run as task** is a legacy-era control. Modern tasks, provided by the `io.modelcontextprotocol/tasks` extension, are server-directed: the client doesn't pick which calls become tasks. For each request, the server decides whether `tools/call` returns a `CreateTaskResult`.

So call the tool as usual and inspect the response. When the server chose to create a task, the result carries `resultType: "task"`, which you can see in both the Protocol and Network tabs. The Inspector then polls that task with `tasks/get`.